A cloud architect's team works on AWS, and she wants to define an agent with stored memory there using Terraform. Among the Claude Managed Agents examples in the Anthropic Terraform provider's repository (anthropics/terraform-provider-anthropic), the one for her is `bedrock`, at `examples/managed-agents/bedrock/`. It creates an agent, a memory store, and a memory on Amazon Bedrock.

This example differs from the other Managed Agents examples in two ways. First, it needs AWS credentials, whereas the others need an API key or profile for the target workspace. Second, its inputs change: it takes `aws_account_id`, `aws_region`, and `agent_role_arn` instead of `organization_id`. She therefore skips the usual `TF_VAR_organization_id` export, supplies values for those three variables, and runs:

```bash
cd examples/managed-agents/bedrock
terraform init
terraform apply
```